A freelance developer building a trip-planning assistant keeps a spreadsheet that guesses request size from the length of the traveler's message. The guess leaves out his long instructions and the tools he gives Claude for flights and hotels.

He can replace the spreadsheet with `client.messages.count_tokens` on the Claude API. The method accepts `system` and `tools` arguments alongside `model` and `messages`, so the `input_tokens` value it returns covers the system prompt and the tool definitions as well as the messages. In the Anthropic Python SDK, the call looks like this:

```python
import anthropic

client = anthropic.Anthropic()
result = client.messages.count_tokens(
    model=MODEL,
    system=SYSTEM_PROMPT,
    tools=TOOLS,
    messages=[{"role": "user", "content": "Plan three days in Lisbon."}],
)
print(result.input_tokens)
```

Here `MODEL` is his model name, `SYSTEM_PROMPT` is the instruction string, and `TOOLS` is his list of tool definitions.